**Migration walkthrough: from a pasted prompt to a custom Agent Skill**

A product team pastes the same instructions for writing release notes into every conversation with claude-sonnet-5-5. Prompts are conversation-level instructions meant for one-off tasks, so this guidance has to be supplied again each time. An Agent Skill, a reusable package of instructions and resources that loads on demand, removes the repetition.

**Step 1: Choose where to add it.** A custom Skill packages domain expertise and organizational knowledge. The team can create it in Claude Code, upload it through the Skills API, or add it in claude.ai settings.

**Step 2: Write the metadata.** The Skill's YAML frontmatter sits between two `---` lines and holds `name` and `description`:

```yaml
---
name: release-notes
description: Draft release notes in the team's house format from a list of changes. Use when the user asks for release notes or a changelog entry.
---
```

**Step 3: Check both halves of the description.** Claude compares each request with the `description` to decide whether to trigger the Skill, so the text must state what the Skill does and when to use it. Above, the first sentence covers the "what" and the second covers the "when".

**Step 4: Stop pasting.** The migration delivers the three key benefits of Agent Skills. Claude is specialized for a domain-specific task. Repetition drops, because the Skill is created once and then used automatically. Capabilities also compose: the new Skill can be combined with others for a complex, multistep task, such as drafting the notes and then producing a document from them.